The Content Quality group in the cookbook-audit skill's checklist, from the anthropics/claude-cookbooks repository, has five items for an Anthropic Cookbook notebook. The notebook should explain why its approaches work. It should discuss when to use the approach. It should mention limitations and considerations. It should provide transferable knowledge. Finally, its choice of model should be appropriate.